`token_wo`, found in the `auth.static_bearer` block of the Anthropic Terraform provider's `anthropic_beta_vault_credential` resource, holds the static bearer token that is sent to the MCP server. An API key or a personal access token are examples of such a value. The argument is a String that is both sensitive and write-only. Write-only arguments never appear in Terraform state or plan output, and setting one needs Terraform 1.11 or later.

```terraform
static_bearer = {
  token_wo = "bearer_exampletoken"
}
```